# Questions about the limits of the Access Transparency log

Anthropic keeps a transparency log, a signed append-only record of Access Transparency events, for Claude Platform organizations that have Access Transparency enabled. These answers mark where its guarantees stop.

**Who has it, and is it stable?**
It belongs to Access Transparency, which eligible customers can use. The log is in beta, which means its endpoints and the shapes of its responses may change.

**Is it certified against any requirement?**
No. Anthropic provides the log for your information. It was neither designed nor certified to satisfy any security, privacy, or regulatory requirement, and deciding whether it suits your own obligations is your responsibility.

**If verification passes, was every access recorded?**
That does not follow. A passing check means the content Anthropic committed has not changed since. It says nothing about whether each access produced an event, or whether an event describes the access accurately.

**Does the log widen coverage or speed up delivery?**
It does neither. What Access Transparency covers, and when events arrive, are unaffected.

**Is the whole event protected by a proof?**
Only the fields that go into its leaf, the serialized form stored in the log. A served field absent from every leaf version, `workspace_uuid` for example, falls outside the proof. When events gain a new field, it becomes covered only after a leaf version includes it.

**All events on my Activity Feed passed inclusion checks. Have I seen everything in the log?**
Not necessarily. An inclusion proof shows that one event you were served is present at its position. It does not by itself show that the feed listed all the leaves the log holds. The log's entry bundles contain every leaf, so read those when you want the complete set of committed events.